Scoring sales leads out of HubSpot requires knowing which fields to read, how many points each signal is worth, and what ideal customer profile (ICP) to assume by default. In Anthropic's small-business plugin, published in the anthropics/knowledge-work-plugins repository on GitHub, those field names, weights and ICP defaults are written down in one place: the reference file `hubspot-scoring.md`, which ships with the plugin's lead-triage skill.